To send a colleague straight to the prompt that Claude Fable 5 runs with on claude.ai and the Claude apps, a developer can link to the model's own entry instead of the top of a page. The page in question is the system prompts overview, part of the Claude Platform release notes, at platform.claude.com/docs/en/release-notes/system-prompts/overview. Claude Fable 5 has a dedicated entry there, and the fragment that points to it is `#claude-fable-5`.